Create External Key, the operation that creates an external key config for your organization, has curl examples for the Claude API, Claude Platform on AWS and Google Cloud (Anthropic managed). All three send an identical JSON body, end their URL in `/v1/organizations/external_keys` and set `anthropic-version: 2026-10-21`. They differ in base URL and in authentication: an Anthropic API key, AWS SigV4 signing and a Google access token, respectively. Only the AWS example adds the `anthropic-workspace-id` header.